An e-bike maker's issue-sorting prompt already says "Be concise," and the developer wants the replies shorter still. An exact output shape went further in Anthropic's August 18, 2026 triage test on Claude Sonnet 5. The baseline asked for two lines and also said "Be concise." This instruction beat it, with 39% fewer output tokens and 13% lower cost per run:

```text
4. Finish with exactly one line in this form: DECISION | LABEL | REASON where DECISION is one of: triage-now, needs-info, close-duplicate; LABEL is one of: bug-confirmed, needs-more-info, duplicate-candidate, feature-request, upstream-issue, perf, ui-polish; REASON is one clause under 15 words. Output nothing after that line.
```

It fixes the line count, lists the allowed values for DECISION and LABEL, limits REASON to one clause under 15 words, and forbids trailing text. The developer can keep that structure and substitute the e-bike app's own categories.